A deputy general counsel at a staffing agency is revising the company's AI policy because AI is now used in an area the old text never covered. A colleague suggests slipping in the new sentence without comment, and she wonders whether the change should be called out.

The drafting standards of the policy-monitor skill, in the `ai-governance-legal` plugin of the anthropics/claude-for-legal repository, call for naming it. The skill separates a policy position that is genuinely changing from one that is just extending. When the position is genuinely changing, the skill tells Claude to say so explicitly in the draft. Its example wording is: "This update reflects that we now use AI in [new category] — the previous language did not cover this." The bracketed placeholder stands for the new category of use. The text is a suggestion, and a human reviews and approves it.